**Q: I just cloned Anthropic's healthcare repo and I'm looking at the prior auth skill. Is there a cheat sheet for the tools it can draw on?**

Yes. The Prior Authorization Review Skill in the anthropics/healthcare GitHub repository includes a file called "Healthcare MCP Tool Reference," at `plugins/healthcare/skills/prior-auth/references/tools.md`. It is a quick reference to the tools of four MCP connectors: Clinical Trials, CMS Coverage, ICD-10 and NPI. Each connector has a table that pairs a tool name with its purpose. The Clinical Trials tools cover ClinicalTrials.gov, the CMS Coverage tools cover Medicare coverage documents, the ICD-10 tools cover diagnosis codes, and the NPI tools cover provider lookups. The skill itself is a Claude Code skill for health insurance payers, and it produces draft recommendations that require human review.